**The `pptx` Agent Skill in Python**

`pptx` is the ID of Anthropic's pre-built Agent Skill for presentations. With the Python SDK, a Messages API request to Claude Opus 5.6 lists it in `container` and adds the code execution tool:

```python
response = client.messages.create(
    model="claude-opus-5-6", max_tokens=16000,
    container={"skills": [{"type": "anthropic", "skill_id": "pptx", "version": "latest"}]},
    tools=[{"type": "code_execution_20260521", "name": "code_execution"}],
    messages=[{"role": "user", "content": "Create a 3-slide presentation on X"}],
)
```

No beta header is involved. The resulting `.pptx` file is written inside the container, and the response includes a file ID for it.